**`mcp-proxy` log as the acceptance check for an added host**

The `mcp-proxy` log on a Docker Compose host shows whether that host is handling traffic for a Claude Enterprise MCP tunnel. Start the stack first:

```bash
docker compose up -d
```

Check the connection, then send test tool calls through the tunnel. Keep going until the log on this host, not another install's log, shows `request completed` with status `200` or `202`.